**Migrating from** is the selector in the Claude Opus 5.6 migration guide that shows the changes and the migration checklist for a chosen starting model. Two groups of older models need special handling. For an Opus model earlier than Claude Opus 4.1, select Claude Opus 4.1. For a Sonnet model earlier than Claude Sonnet 5, follow the Claude Sonnet migration guide first, and come back to Claude Opus 5.6 afterward.